**`Gateway hosts must be on your organization's private network; <host> resolves to the public (or unrecognized) address <ip>`**

This `/login` error means the Claude apps gateway hostname resolves to at least one public IP address. Claude Code inspects every resolved address and needs all of them to be private. A frequent cause is a dual-stack name (IPv4 and IPv6) with one public family; AWS internal dual-stack load balancers, for example, return public-range AAAA addresses. Drop the public-range record or serve a separate internal-only DNS name. If your organization owns that public space and uses it internally, declare the block instead.